The required OWASP headers for Zoom Apps are five HTTP response headers that Zoom's security review expects on all responses, according to the Zoom Apps security guide in the partner-built Zoom plugin (anthropics/knowledge-work-plugins). Each has a required value:

| Header | Required value | Purpose |
|---|---|---|
| `Strict-Transport-Security` | `max-age=31536000` | Force HTTPS for 1 year |
| `X-Content-Type-Options` | `nosniff` | Prevent MIME type sniffing |
| `Content-Security-Policy` | `frame-ancestors 'self' zoom.us *.zoom.us` | Allow Zoom to embed the app |
| `Referrer-Policy` | `same-origin` | Limit referrer info |
| `X-Frame-Options` | `ALLOW-FROM zoom.us` | Legacy frame control |